An IT director at a shipping company on the Claude Enterprise plan notices that staff have moved well beyond chatting with Claude. Developers work with it in the terminal, and office staff use it on desktops and phones. She wonders when her security colleagues first gained a way to retrieve records of that work.

The date is August 11, 2026. On that day Anthropic announced that Claude's Compliance API, the interface that security and compliance teams use to see how Claude is used across an organization, had been extended to two more products. It covered Claude Cowork across the desktop app, web, and mobile, and Claude Code in the CLI (command-line interface) and the desktop app. At the announcement, this coverage was in beta for Claude Enterprise customers. An update on August 26, 2026 declared it generally available.